Should a ferry operator's record collector give up on a 504, or hammer the endpoint every half second as it does now? Neither suits Claude Platform's Compliance API, which classes 502, 503, 504 and 529 as transient errors. The expected handling is exponential backoff: retry, and lengthen the wait after each failed attempt.

Before each retry, the collector has to look at the `x-should-retry` response header. When its value is `false`, the request is not retried, even though the status is in the transient group.

Three cases are exceptions to this backoff rule and need their own handling:

- local sessions temporarily unavailable (local sessions are those that run on users' machines)
- a delete not run
- Security posture errors

A collector that reads local sessions, deletes resources or calls the Security posture endpoint should not assume that the general rule covers those responses.